**Comparison: building n8n workflows before and after the AI Workflow Builder**

n8n is a platform for building AI workflows and agents out of connected nodes. Its AI Workflow Builder is a chat-based workflow creator and debugger powered by Claude. The contrasts below come from the Claude customer case study on n8n.

| | Before the builder | With the builder |
|---|---|---|
| Where the AI conversation happens | For many users, in a separate tab running a chat-based LLM | Inside n8n |
| What the model knows | It lacked context about what was happening in the tool | It has context about the user's workflow |
| What the user needs | An understanding of node types, connection logic and configuration options | A description of what to automate; Claude works out the pieces and their arrangement |
| Time to a workflow | Usually 10-30 minutes to build manually | Typically three minutes for the first generation |
| Help with a broken workflow | Documentation or community forums | Describing the problem in the chat and getting help fixing it |

The two-tab habit ran as a loop. A user described an automation to the external model, copied the suggested workflow, pasted it into n8n, hit an error and started again. The case study grants that this worked, but the outside model could not see what n8n was doing. Moving the conversation into the product is what the case study calls the clearest before-and-after, and it says the added context makes errors more diagnosable and suggestions more relevant.

The three-minute figure refers to the first generation of a workflow, and it is described as typical.